An example of a good result is worth including when delegating a task, whether as a link, as pasted content, or as a description of where it lives. The same goes for the other material that the task relies on: the request should name which inputs to use. Those inputs can come from the channel itself, from a workspace search, or from the connections and attached files of that channel, all of which Claude Tag is able to use.